**Being asked before new tools and new sites in Claude Science**

Some users want Claude to check with them before it reaches for a tool it hasn't used yet or visits a site it hasn't opened. Claude Science, which brings plugins and interactive viewers into Claude, offers that behavior through the permission setting in the message box. That setting determines how much independence Claude has. Choosing **Manual** makes Claude request your permission ahead of new tools and new sites, whereas Auto lets it proceed without asking about each step.